# Annotated listing: from two stored IDs to a running session

A team has already created a Claude Managed Agents agent and environment and keeps their IDs in `agent_id` and `environment_id`. The listing below starts a session with the Anthropic Rust SDK. Managed Agents is in beta; the methods under `client.beta()` send the beta header on their own, and among cloud platform clients only `platforms::aws` and `platforms::google_cloud` include them.

```rust
use anthropic::types::beta::sessions::{                          // (1)
    BetaManagedAgentsBudget, BetaManagedAgentsSessionAsyncToolsParams, SessionCreateParams,
};
use anthropic::types::beta::{BetaCurrency, BetaMonetaryAmount};  // (2)

let cap = BetaMonetaryAmount::builder().amount("500").currency(BetaCurrency::Usd).build(); // (3)
let params = SessionCreateParams::builder()
    .agent(&agent_id)                                            // (4)
    .environment_id(&environment_id)
    .build()                                                     // (5)
    .async_tools(BetaManagedAgentsSessionAsyncToolsParams::enabled()) // (6)
    .budget(BetaManagedAgentsBudget::limit(cap));
let session = client.beta().sessions().create(params).await?;    // (7)
```

1. The parameter, budget and async-tools types are all found in the `sessions` module under `anthropic::types::beta`.
2. `BetaCurrency` and `BetaMonetaryAmount` are not in that module. They come from `anthropic::types::beta` itself.
3. The amount is a string and its unit is the cent. This cap is $5; a $25.00 cap would be written `"2500"`.
4. The existing agent and environment are referenced by ID. Neither is redefined here.
5. Agent and environment are set on the builder, above this line. The additional settings follow it and are applied to the built `SessionCreateParams`.
6. `enabled()` turns async tools on for this session. The budget on the next line must be supplied now, since adding one after creation isn't possible.
7. This call creates the session, and `session.id` then holds its identifier.